**Do I get to see the leads before Apollo's sequence-load skill does anything with them? I believe there's a preview.**

There is. The `sequence-load` skill in the Apollo plugin for Claude Code and Cowork searches for people with `mcp__claude_ai_Apollo_MCP__apollo_mixed_people_api_search`, using the targeting criteria from your request. It sets `per_page` to the number of contacts you asked for, or to 10 by default. The candidates then appear in a numbered preview table showing each person's name, title, company and location. This preview comes before enrichment, contact creation and enrollment in the outreach sequence.